**`PgUp`, `PgDn`, and `/tui default` in Claude Code**

In Claude Code's fullscreen rendering, where Claude Code scrolls the conversation itself, `PgUp` and `PgDn` move half a screen per press. They let you travel faster without altering the mouse wheel scroll speed. The command `/tui default` takes a different approach: it switches Claude Code to the classic renderer, which lets you use your terminal's native scrollback instead.